**When you don't know whether the old release will start: a walkthrough**

Suppose that you run self-hosted Claude Managed Agents on Kubernetes, an upgrade from 0.17.0 has introduced a fault that you can't fix, and you aren't sure whether 0.17.0 will run on the migrated database.

Begin while the new release is still up. Open the documentation in its archive and find the rollback steps for every setting added since the upgrade. Some, such as TLS for the egress gateway, must be undone before the new release stops. Write down each one that you undo, and read the archive's `CHANGELOG.md` for extra work tied to each release.

Next, think about sessions that grew under the new release. One that exceeds the old release's limits ends permanently at its next turn. Among your edits to the pre-upgrade files, carry over these values:

- `server.resources.limits.memory`: repeat any memory limit that the server has now. On Docker Compose, that limit goes on the server's service in the old `docker-compose.yml`.
- `limits.max_event_read_bytes` and `limits.max_model_request_bytes`: copy each one that you raised. A target of 0.16.x or earlier would skip these, since it doesn't start with either setting.

When the remaining preparation is complete, try the redeploy, which has two possible results:

- **0.17.0 accepts the database.** The rollback proceeds and you keep every record.
- **0.17.0 refuses the database.** The database is left as it was, so you can still restore your backup. The restore discards everything written since the backup started.

Restoring without the attempt would risk that loss in a case where a redeploy might have kept all the data.